Claude Haiku 5.5 can return a 400 error for several request features that code written for Claude Haiku 4.5 may rely on. Anthropic names manual extended thinking, set through `budget_tokens`, along with three sampling parameters and assistant message prefill, where the request supplies the opening of the model's reply. The parameters in question are:

```
budget_tokens
temperature
top_p
top_k
```